The operator of an invoice-reconciliation agent stops it by mistake and wants to turn it back on a few seconds later. Reversing that quickly carries a risk on a self-hosted Claude Managed Agents server.

A pause starts with the agent's `status.type` at `pausing` and reaches `paused` usually within 30 seconds. Unpausing before `paused` can let a worker run an open tool call with no message from the client, or let the agent answer an earlier message. The operator should repeat this check with the Python SDK until the type reads `paused`:

```python
client = Anthropic()

agent = client.beta.agents.retrieve("agent_local_011CYm1BLqPXpQRk5khsSXrs")
print(agent.to_dict().get("status"))
```

Reaching `paused` doesn't close everything. Custom tool calls and calls that wait for approval can remain open in that state.